A reporter writing about isolation among city residents in Korea wants to know whether any technology company treats that problem as its reason for building a product. WRTN does. The company, a consumer AI aggregator that uses Claude, addresses urban loneliness through interactive storytelling and AI companionship.

Anthropic's case study on WRTN frames the need around Korea's fast-paced urban environment, where keeping up traditional social connections is challenging. Djay Lee, WRTN's CPO and co-founder, gave the reporter's subject a direct description there: "If you're living in the city, you want to have meaningful connections with your friends, families, and loved ones. But often, you can't be and you're very lonely." In her article, she presents this as Lee's view of the need that WRTN's platform sets out to meet.